A shop owner checks a draft quote and asks why his past job hours did not outrank the estimate worked out from the part's shape. In the claude-for-manufacturing plugin's consolidated dataset, those operation actuals were flagged `probable_standard`, meaning the ERP likely posted the planned standard time instead of the time the job took. Flagged rows are not removed; they stay on the `operation_actuals` tab and are shown. Each must carry a `confidence_reason` giving the arithmetic that set the flag: which work orders, which figures, and how far apart they were, so he can read the basis himself. The `quote-build` skill never ranks such actuals above a geometry-derived estimate, because, in the contract's words, "they may be the routing wearing a work order number."